After reading that Claude Opus 5.5 is a current model, the developer of a pottery studio's class-booking assistant pastes the words "Claude Opus 5.5" into the environment variable that supplies the model for each Claude API request.

Those words are the friendly name, a label for people to read, and a friendly name is not a model ID. The ID to send is the lowercase, hyphenated alias, which for this model is `claude-opus-5-5`. The alias should be copied from the exact IDs of current models, because guessed or constructed IDs cause API errors when they are wrong. The Models API keeps the two values in separate fields, and this Python SDK loop prints each pair while paginating automatically:

```python
for m in client.models.list():
    print(m.id, m.display_name)
```

The `id` value belongs in the environment variable, and `display_name` suits a label on screen.